A treasury accountant asks two different questions about TRES Finance in one afternoon. First he wants everything customized for one chain, and later he wants everything customized for one wallet across all chains.

Both are answered by the `platformSettings` query of the TRES MCP GraphQL API, and the combination of arguments decides the scope. The tres-settings-management skill in the TRES Finance plugin for Claude Code spells out four cases. With no arguments, the query returns all stored platform settings. Passing `platform` alone returns the platform-wide settings plus every per-wallet override for that platform, which covers his first question. Passing `internalAccountId` alone, the wallet's ID in TRES, returns all platforms for that wallet, which covers the second. Giving both `platform` and `internalAccountId` narrows the result to the per-wallet override only.